**Conservative posture (ip-legal cease-desist skill)**

Conservative is the softest of the three enforcement postures in the cease-desist skill of Anthropic's ip-legal plugin (claude-for-legal repository). Under it, the skill calls for soft letter framing and a "we'd like to discuss" opening. The deadline is longer than under the aggressive or measured postures, or there is no hard deadline at all. Language about the consequences of non-compliance is either muted or left out entirely.